A wholesale bakery's ordering portal has a release helper that goes deaf during each deploy: the slow function is called inline, so no events are read and no messages go out until it returns.

Async tools in Claude Managed Agents (beta, header `managed-agents-2026-04-01`) let a custom tool, which the client's own code executes, run in the background. In Python, the event loop hands the call to a thread:

```python
case "agent.custom_tool_use" if event.name == "deploy":
    threading.Thread(target=deploy, args=(event.id, event.input)).start()
```

The `deploy(call_id, tool_input)` function does two jobs inside that thread: it runs the tool, then sends a `user.custom_tool_result` event with `call_id` as `custom_tool_use_id`. Meanwhile the main loop continues reading events and can send further `user.message` events. Because this line doesn't check the call's permission outcome, use it only with tools on `always_allow`, the default for a custom tool created through the API.